Issuing an OAuth token with no user behind it isn't an option when Claude signs in to a remote MCP server. A developer who wants Anthropic to hold a client ID and secret can use `oauth_anthropic_creds`, known as Anthropic-held client credentials, but users must still consent on the OAuth screen when they connect. The userless, machine-to-machine flow that Claude connectors don't support is the `client_credentials` grant.